**Can I enable file checking in Inference hooks today and teach my server about files next sprint?**

Do it in the opposite order. With **Check files** (beta) on, Anthropic sends your AI security server a file frame, a request for a verdict on an uploaded file. The Inference hooks protocol tells servers to allow a frame type that they don't recognize, so a server that hasn't been updated normally answers `allow`. Every file then gets through.

**Failure handling** won't catch this, whatever its setting. It decides what happens when the server is unreachable or verdicts time out, and an outdated server is delivering a verdict. Add your file-frame rules to the server first, then turn on **Check files** in your Claude Enterprise organization's Inference hooks settings.